A data engineer has written reusable instructions for database migrations and a check script that goes with them. The check currently lives in his general Claude Code settings, far from the instructions, so it fires during unrelated work and gets forgotten when the instructions are shared.

Claude Code lets him keep the two together. Settings files and plugins aren't the only homes for hooks, the handlers that run automatically at lifecycle events: skills and subagents can define hooks directly in their YAML frontmatter, the block between `---` lines at the top of the file. The configuration format is the same as for settings-based hooks, with an event name, a matcher and a list of handlers under a `hooks:` key.

Lifetime depends on the component. Skill hooks don't run before the skill is invoked, and subagent hooks run only while that subagent is running.